Claude for Google Workspace, the add-on Anthropic put into public beta on October 6, 2026, lets Claude work inside Google Sheets. There Claude can write formulas, build pivot tables and native Sheets charts, and add new tabs. When a task involves joins or data cleaning, Claude can pull a range into Python and write the results back into the sheet.